# Troubleshooting: "Auto mode is unavailable" in Claude Code

**Symptom.** Claude stops working and Claude Code shows:

```text
Auto mode is unavailable — the server returned no safety verdict for the last 10 responses, so Claude stopped. Send a message to try again, or switch out of auto mode.
```

**Cause.** Auto mode, the permission mode in which a classifier reviews actions before they are approved automatically, got repeated responses that carried no safety verdict from the server. After such a run, it can halt the turn.

**Where you see it.** An interactive session displays the text as a warning in the transcript, and the turn is over. A non-interactive run started with `-p` ends and reports an execution error; under the default text output, look for the message on stderr.

**Fixes.**

1. Read what was denied. In an interactive session, `Ctrl+O` brings up the transcript viewer, which holds the text of the `gave no verdict` denials.
2. Send another message. Claude makes a new attempt, and the response count restarts. One exception applies: a denial naming `(the conversation is too long for the check)` will recur until you shorten the conversation with `/compact`.
3. Inspect the network path if the stop keeps returning. When your requests pass through an LLM gateway or proxy, find out whether it truncates streaming responses or rewrites them.
4. Take over the approvals. Switching out of auto mode lets you approve the actions yourself.